Seeing tool activity from a Managed Agents self-hosted sandbox in your traces depends on a network path and a tracing setup. The sandbox must be allowed to reach your OpenTelemetry Collector or observability platform. Anthropic SDK tracing must also be configured in the particular process where the worker runs. In the resulting trace, a tool result submission shows the Claude API's span as a child of the SDK's span for the same request. The worker in question is the environment worker of the Python, TypeScript, and Go SDKs.